Someone facing a decision at work may want several viewpoints from people who have already been through the same situation. The Claude marketplace lists a connector aimed at that need, called SuperMe, which users can add to Claude. According to its own listing, SuperMe is a way to ask people who have been there, gather multiple perspectives, and arrive at better decisions about one's work.